"Where did this number come from?" a portfolio manager asks, pointing at an uncaptioned figure in a new report on a company. The figure before it uses a different style, and the numbering jumps around, so she cannot even cite it in an email.

Anthropic's anthropics/financial-services repository addresses these complaints in its initiating-coverage equity research skill. The formatting checklist for Task 4 (Chart Generation) calls for consistent styling across all charts, sequential figure numbering, clear titles and captions, and a source citation on every chart. It also asks for a professional appearance.

The success criteria for Task 4 go one step further: the chart package should be accurate and auditable to the data behind it, namely the financial model or the valuation. With a citation on each figure, the manager has a reference to follow back to those numbers.